**Q: I'm new to the code-modernization plugin. Can I open its side pane without clicking, and can I stop it from popping up by itself?**

A: Yes to both. In the code-modernization plugin for Claude Code, typing `/modernize-panel` shows or hides the live progress pane from the keyboard. It also shows the pane for a legacy tree that nothing has analysed yet. If the workspace has nothing to show, the pane says so and names the one command to type, `/code-modernization:modernize`.

The `panel` option controls automatic opening. Setting it to `command` makes the pane open only on request. Setting it to `off` gives you no pane and no bar, the bar being the one-row summary that otherwise sits above the prompt while the pane is off screen.